Scripts that enable, disable, or update Claude Code plugins can get a machine-readable result by adding `--json` to `claude plugin enable`, `claude plugin disable`, or `claude plugin update`, as in `claude plugin update formatter@my-marketplace --json`. The script should parse the last line of stdout, which holds a single JSON object shaped like the one from `claude plugin install --json`, with `command`, `outcome`, and `message` always present. That line is absent after a usage error, where the reason goes to stderr and the exit code is `1`.